**When is it legitimate to put actual dollar amounts on projected Claude API savings?**

A dollar range is the right unit when you have the usage and cost reports for the spend in question. In that case, state each lever's savings ceiling, meaning the most that a change such as prompt caching or batch processing could save, as a range in dollars and attach the label `measured`. The label tells readers that the figure rests on reported spend and keeps it distinct from an estimate. Weaker data gets a weaker unit: app-side `usage` logs or a bill total support a percentage of the bill, and a pure code read supports only relative buckets.